Shell commands in Anthropic's Python orchestration mode example (parallel subagent fan-out on the Claude API) execute locally. The file sets a 60-second timeout for bash and an 8000-character ceiling for tool results, as the constants below show. The tool's definition comes from Anthropic, and its identifier is `bash_20250124`.

```python
BASH_TIMEOUT_SECONDS = 60
TOOL_RESULT_MAX_CHARS = 8000
```